**Shape of a Zoom GraphQL error response**

The sample error response for the Zoom GraphQL API (beta), given in the GraphQL reference of the partner-built Zoom plugin for Claude, sets `data` to `null` and places one entry in the `errors` array. That entry has four parts: `message`, `locations` (a line and a column), `path`, and `extensions.code`. The example message is "User not found" and its code is `NOT_FOUND`.

```json
{
  "data": null,
  "errors": [
    {
      "message": "User not found",
      "locations": [{ "line": 2, "column": 3 }],
      "path": ["user"],
      "extensions": {
        "code": "NOT_FOUND"
      }
    }
  ]
}
```